AI Fluency for Scientists (beta) is a course offered by Claude Academy. It is a structured program whose stated aim is to teach scientists how to approach their work in an AI-fluent way. The course is made up of 40 lessons and takes about 3 hours in total. It does not award a completion badge, and it carries a beta label.